**What exactly is `LegacyEnumSchema` in MCP, and should I use it for new code?**

`LegacyEnumSchema` is the name that SEP-1330, a Model Context Protocol (MCP) proposal created on 2025-08-11, gave to the earlier enum form. Its TypeScript definition:

```typescript
/**
 * Legacy: Use TitledSingleSelectEnumSchema instead.
 * This interface will be removed in a future version.
 */
export interface LegacyEnumSchema {
  type: "string";
  title?: string;
  description?: string;
  enum: string[];
  enumNames?: string[]; // Titles for enum values (non-standard, legacy)
}
```

The `enum` array holds the values, and the optional `enumNames` array holds their display titles. That second property is non-standard. The doc comment answers your other question: use `TitledSingleSelectEnumSchema`, because the legacy interface is slated for removal in a future version. SEP-1330 kept it supported for the time being, and the current MCP specification governs its present status.